A developer at a small insurance brokerage has been asked to connect the company's phone system to the customer database that agents use all day. The phones run on Zoom Phone, and she wants one place that covers sign-in, call events and dialing.

The partner-built Zoom plugin in Anthropic's knowledge-work-plugins GitHub repository has a skill for this work. The plugin is a Claude plugin for planning, building and debugging Zoom integrations, and the skill is `build-zoom-phone-integration`, written as `/build-zoom-phone-integration`. It is a reference skill for Zoom Phone, meant for use after routing to a phone workflow. Its description covers implementing OAuth, Phone APIs, webhooks, Smart Embed events, URI schemes, CRM or CTI dialers, or call handling automation. Her customer-database project falls under CRM dialers, with OAuth and call events alongside.